**The Express server in the MCP Apps example**

The Express server in the TypeScript MCP Apps example exposes the MCP server over HTTP at `http://localhost:3001/mcp`. It applies `cors()`, `originValidation(...)` and `express.json()` middleware, then routes `/mcp` to a handler made with `toNodeHandler` from `@modelcontextprotocol/node`. `createServer` is the function that builds the `McpServer`.

```typescript
const expressApp = express();
expressApp.use(cors());
expressApp.use(originValidation(["localhost", "claude.ai"]));
expressApp.use(express.json());

const handler = toNodeHandler(createMcpHandler(createServer));
expressApp.all("/mcp", (req, res) => void handler(req, res, req.body));

expressApp.listen(3001, (err) => {
  if (err) {
    console.error("Error starting server:", err);
    process.exit(1);
  }
  console.log("Server listening on http://localhost:3001/mcp");
});
```